**I have an Admin API key. Which environment variable do I put it in so that MCP tunnels `setup init` can log in?**

None, because MCP tunnels endpoints on Claude Platform (research preview) don't accept Admin API keys. `setup init` authenticates through Workload Identity Federation (WIF), which supplies the access token that those endpoints require. The command reads these variables:

- `ANTHROPIC_FEDERATION_RULE_ID`
- `ANTHROPIC_ORGANIZATION_ID`
- `ANTHROPIC_WORKSPACE_ID`, which is optional
- `ANTHROPIC_IDENTITY_TOKEN_FILE` or `ANTHROPIC_IDENTITY_TOKEN`

For the last item, set exactly one of the two variables. Setting both, or neither, doesn't meet the requirement. The access token for the tunnels endpoints needs the `workspace:manage_tunnels` scope.